Adam Driussi, CEO of Quantium, said in Anthropic's case study that the company was taking the practical insights from its own AI transformation with Claude to its enterprise clients globally. The aim Driussi stated was to help those clients "move beyond AI experimentation to create genuine competitive advantage." Quantium is a data analytics and AI consulting company, and Driussi is also its co-founder.